Not every GET route under an environment's `/work` path is open to `roles/claude.viewer` on Claude Models on Google Cloud (Anthropic managed). Polling for work with `GET /v1/environments/{environment_id}/work/poll` is a worker action that needs `environments.processWork`. A dashboard that merely watches the queue at `GET /v1/environments/{environment_id}/work`, its statistics at `/work/stats`, or one item at `/work/{work_id}` works with the viewer role, as those reads need only the IAM permission `environments.get`.